The signature check on a Claude Enterprise MCP tunnel release is something you run yourself, with cosign 3 or later, ahead of every install and every upgrade. Signatures exist on the Helm chart, on `tunnel-gateway` (the proxy image) and on `tunnel-client`, all applied by Anthropic's release workflow. Helm doesn't check them, and neither do Argo CD or Docker.